Before calling a C# move to Claude API version `2026-10-21` finished, read the package versions rather than trusting that everything installed. A mismatch can pass installation and surface only when the code runs. With `Anthropic` at 13.0.0, each of `Anthropic.Aws`, `Anthropic.Bedrock`, `Anthropic.Foundry`, `Anthropic.GoogleCloud`, `Anthropic.Mcp` and `Anthropic.Vertex` that the project references should be at 1.0.0, the version that needs `Anthropic` 13.0.0. Where the code calls a model numbered 4.6 or lower on Amazon Bedrock, it should not have left its existing SDK version.